**The `kubectl wait` timed out while I was stopping a Helm install of our Claude Enterprise MCP tunnel. Did it uninstall? What now?**

It didn't, because `helm uninstall` is chained behind the wait with `&&`. Run `kubectl -n mcp-tunnel get pods` and look for a stuck pod before trying again. Then repeat the full sequence, which scales the deployment to zero, waits up to 330 seconds for the gateway pods to be deleted, and uninstalls:

```bash
kubectl -n mcp-tunnel scale deployment/mcp-tunnel --replicas=0
kubectl -n mcp-tunnel wait --for=delete pod --timeout=330s \
  -l app.kubernetes.io/instance=mcp-tunnel,app.kubernetes.io/component=gateway &&
  helm uninstall mcp-tunnel -n mcp-tunnel
```

Use the departing install's own cluster context and name. Argo CD and `kubectl apply` installs omit `helm uninstall` and the `&&` before it.